**New to this. After Claude's first reply I tried to edit the instructions on my SDK thread object and the next turn was refused. Is the conversation stuck with them forever?**

That thread is, but the conversation isn't. With message threads (beta), `system` and `tools` go only in the create request, and once a thread has a response the SDK helper refuses any turn that changes them. Either `fork` the thread and call `update` on the fork before its first turn, or start a new thread from the helper's `params`. Both routes send the whole conversation again in a new create request. One warning: on models such as Claude Opus 5.6, the change invalidates earlier `thinking` and `redacted_thinking` blocks and can cause a 400. A fork keeps those blocks; `params` lets you remove them.